`ArgumentException` in C# and `IllegalStateException` in Java both report the same mistake under Claude API version `2026-10-21`: an Anthropic SDK client was given two credentials. The C# SDK v13 throws as soon as the second credential is set. The Java SDK v3 throws from `build()`, and the exception names the two credentials. The Go SDK v2 reports it later, because `anthropic.NewClient` returns no error, so every request that the client makes fails instead.

```csharp
// Throws an ArgumentException in v13
AnthropicClient client = new() { ApiKey = apiKey, AuthToken = token };
```